**Q: I have a folder of plain-text reports and want to turn them into a graph of who did what. Has Anthropic published anything on doing that with Claude?**

Yes. The Claude Cookbook has a guide called "Knowledge graph construction with Claude", published March 23, 2026. It builds a knowledge graph, meaning entities stored as nodes and typed relations stored as edges, out of unstructured text. Claude handles four jobs in it: entity extraction (finding people, organizations, places, events and artifacts), relation mining (finding how those entities connect), deduplication (merging different names for the same thing), and multi-hop graph querying (answering questions that chain several facts). The code is Python with the Anthropic SDK, and the worked example is a small set of Wikipedia summaries about the Apollo program.